# Deleting a Claude project through the Compliance API

Anthropic's Compliance API includes an endpoint, Delete project, that removes a Claude project for compliance purposes. It is called with the HTTP method `DELETE` on this path:

```
DELETE /v1/compliance/apps/projects/{project_id}
```

The placeholder `{project_id}` is the endpoint's only path parameter. It is a string, and it must be the project's ID in the form that the list endpoint returns, such as `claude_proj_abc123`. Filled in with that example value, the path becomes `/v1/compliance/apps/projects/claude_proj_abc123`.

## What the call removes

Delete project performs a hard delete, and its reach extends past the project itself to all of the data associated with it. That data includes:

- every document and file in the project
- every role assignment
- the knowledge base, if RAG is enabled
- sync sources

The knowledge base is the one conditional entry in this list, since it applies when RAG is enabled for the project.

## The precondition on chats

Chats are treated differently from documents, files and role assignments. They act as a blocker: the project must have no attached chats at the time of the request. When chats exist, the Compliance API answers with status 409. A project that holds many files and role assignments but no chats meets the precondition, while a project with even one attached chat does not.